**We're moving a Claude Managed Agents research agent over to Amazon Bedrock. It pulls pages from URLs, greps through files and runs shell scripts. Will any of that stop working?**

Pulling pages from URLs with the built-in tool will. Amazon Bedrock offers Managed Agents in beta for all models, but two tools from the agent toolset (the built-in tools Claude uses in a session) are missing there: web fetch (`web_fetch`), which fetches content from a URL, and web search (`web_search`). Those two are the stated exceptions, so `grep` and `bash` are not among the tools Bedrock leaves out. If the agent also needs to search the web, it can use AWS's Web Search Tool through Amazon Bedrock AgentCore Gateway.